The Update Bundle Plugins endpoint in Anthropic's beta organization API for Claude Tag (`POST /v1/organizations/claude_tag/bundles/{bundle_id}/plugins`) treats new and existing Plugins differently. Any Plugin that the update adds to the Bundle must be available to the organization. A Plugin the Bundle already holds is not subject to that condition and can always be kept.